**`/rewind`, `/doctor`, `/debug` and `/feedback` in Claude Code**

Claude Code provides these four commands for when something goes wrong in a session. `/rewind` rolls both code and conversation back to a checkpoint. `/doctor` runs a setup checkup that diagnoses installation and configuration issues and can fix them. `/debug` diagnoses runtime issues. `/feedback` reports a bug and attaches session context to the report.